**What `definition` may contain**

`definition`, the payload of a `tool_definition` object in the Claude Messages API's `inline-tools-2026-09-15` beta, takes the same object as an entry in the `tools` array. That can be a custom tool, an Anthropic-defined client tool or an Anthropic-defined server tool, with its usual configuration such as `cache_control` and `defer_loading`. Two tools are excluded during the beta: computer use and browser use. Defining either in a message returns a 400 error that says so. Declare them in `tools` and offer them with a `tool_addition` block that uses a reference.